In-house counsel at a chain of urgent care clinics blocks out several weeks for a contract exchange with Anthropic. He expects a sales call, a document to mark up, and a signed copy to send back before clinicians can use patient information in Claude.

That cycle isn't required. Eligible Claude Enterprise organizations can enable HIPAA directly from organization settings, with no sales or legal cycle. The Business Associate Agreement (BAA) is click-to-accept inside the flow, so there is no separate document to sign and return. The Primary Owner downloads and reviews it there, and clicking "Accept and enable HIPAA" constitutes acceptance.

Counsel should drop the plan to mark up the text, because the BAA in the self-serve flow is a standard agreement and can't be modified. Review is still required before accepting, since the change can't be reversed from organization settings.